**Q: I've always assumed `haiku` in Claude Code means Haiku 4.5 no matter where you run it. A teammate says they're getting something newer. Who's right?**

Both of you can be, depending on version and provider. In versions before v2.1.154, the `haiku` alias resolved to Haiku 4.5 on every provider, which is where your assumption comes from. In Claude Code v2.1.293, `haiku` changed to resolve to Haiku 5.5 on the Anthropic API. That change named only the Anthropic API, and on Amazon Bedrock and Claude Platform on AWS the alias gives Haiku 4.5. Your teammate is probably on the Anthropic API with v2.1.293 or later.